`monthly_limit` is a `number | null` field in the `extra_usage` block of `SDKUsageReport`, the TypeScript Agent SDK's structured `/usage` report (experimental, exported from v0.3.273). It gives the usage-credits spending cap for the billing period in minor units of `currency`, such as cents for USD. The value is `null` when the account has no spending cap of its own. On Team and Enterprise plans, an application shouldn't render that `null` as unlimited.